**How should I structure a loop that pulls all older activities from the Compliance API Activity Feed?**

Drive it with `last_id` and `has_more`. Begin with your stored cursor, the opaque `last_id` string saved by an earlier run. If you have none, leave out `after_id`. Store each page, advance the cursor only when `last_id` is not null, and stop once `has_more` is false:

```text
cursor = stored_cursor
loop:
  if cursor is not null:
    page = GET /v1/compliance/activities?after_id={cursor}&limit=100
  else:
    page = GET /v1/compliance/activities?limit=100
  store(page.data)
  if page.last_id is not null:
    cursor = page.last_id
  if not page.has_more: break
persist(cursor)
```

The cursor is persisted after the loop finishes, when every page it covers has been stored. Because the feed is sorted newest first, each `after_id` request reaches older entries.